List the features your application sends to Claude before you configure a deployment in Microsoft Foundry, because the feature set follows from where inference runs. If the list contains code execution, the Files API, Agent Skills or programmatic tool calling, Azure infrastructure is ruled out. Foundry deployments running there deliberately answer such requests with a `400 Bad Request` error. The option that accepts them is called Hosted on Anthropic, and the one that refuses them is Hosted on Azure.